**Are the retention rules looser on the 5.2 models?**

*I remember Claude Fable 5.1 needing 30-day retention. I figured that was temporary and Claude Fable 5.2 dropped it.*

It still applies. Claude Fable 5.2 and Claude Mythos 5.2 are designated Covered Models and require 30-day data retention, exactly like Claude Fable 5.1 and Claude Mythos 5.1. On the Claude API, a request fails when it comes from an organization or workspace without 30-day retention. Under a legacy zero data retention (Legacy ZDR) arrangement, the models are unavailable unless Anthropic expressly authorizes it. An organization with Legacy ZDR should either contact its Anthropic account team or configure retention for individual workspaces. Details vary by platform, so review the requirements for the one you use.